Period-over-period change on a dashboard's headline-number card is the difference between the current and previous values, divided by the previous value, times 100: `((value - previousValue) / previousValue) * 100`. A missing or zero `previousValue` skips that step, so no change is computed or displayed, while the main figure is still written with `formatValue(value, format)`. The function doing this in the `/build-dashboard` skill, from the data plugin in Anthropic's knowledge-work-plugins repository, is `renderKPI`, whose `format` argument defaults to `'number'`.

```javascript
function renderKPI(elementId, value, previousValue, format = 'number') {
```